The add-tracking skill is part of Order Management for Etsy, a plugin in the Claude marketplace. It adds tracking numbers to Etsy orders or marks the orders as shipped, and it does so after the seller checks each match. The skill is meant for situations where a seller pastes tracking numbers, has a carrier export, or asks to complete or close orders.